# Worked example: logging the outcome of a turn from `ResultMessage`

In the Claude Agent SDK for Python, `ResultMessage` carries the outcome of a query. The function below reads four of its fields and needs version 0.2.126 or later.

```python
def describe(result):
    if result.terminal_reason in ("aborted_streaming", "aborted_tools"):
        print("cancelled by interrupt()")
    elif result.is_error:
        print("error, API HTTP status:", result.api_error_status)
    else:
        print("ended:", result.terminal_reason)

    print("deferred:", result.deferred_tool_use)

    for key, usage in (result.model_usage or {}).items():
        print(key, usage.get("canonicalModel"), usage.get("provider"))
```

**Why the loop ended.** `terminal_reason` arrived in 0.2.126 as the counterpart of the TypeScript SDK's `SDKResultMessage.terminal_reason`. Its values include `"completed"` and `"max_turns"`. The two values tested first, `"aborted_streaming"` and `"aborted_tools"`, mean that the turn was cancelled through `ClaudeSDKClient.interrupt()`.

**Which API failure occurred.** Version 0.1.76 added `api_error_status`, typed `int | None`. It holds the HTTP status code of a failing API call, such as 429, 500 or 529, and it is safe to log when classifying failures where `is_error=True`.

**Whether a tool call was deferred.** Version 0.1.74 let a pre-tool hook answer `"defer"` in `PreToolUseHookSpecificOutput.permissionDecision` and added the `DeferredToolUse` dataclass on `deferred_tool_use`. This matched the deferred tool use round trip in the TypeScript SDK.

**Which model was used.** In 0.2.126 the type of `model_usage` changed from `dict[str, Any]` to `dict[str, ModelUsage]`. `ModelUsage` is a TypedDict shaped like its TypeScript equivalent. The example uses `.get()` because `canonicalModel` and `provider` are optional. They identify a model stably across provider-specific aliases.